**Q: What do I pass to `new App()` in ext-apps?**

Three arguments, in order: an object with the widget's name and version, a capabilities object, and an options object. The `App` class comes from `@modelcontextprotocol/ext-apps` and runs in the browser, inside an MCP app widget (interactive UI that an MCP server renders inline in chat). The `build-mcp-app` skill in Anthropic's `mcp-server-dev` plugin gives this example:

```js
const app = new App(
  { name: "MyWidget", version: "1.0.0" },
  {},                       // capabilities
  { autoResize: true },     // options
);
```

"MyWidget" is only a placeholder, so replace it with your own widget's name. The capabilities object is empty in this example, and the single option shown is `autoResize: true`.